A newly hired regulatory analyst has been burned before by alert tools that reported everything, until the team stopped reading them. She has just added the Regulatory Legal plugin in Claude Cowork and wants it tuned to her company.

The skill for that setup is `/cold-start-interview`. It does three jobs: it builds her watchlist, indexes the policy library, and learns her materiality threshold, the bar that decides which changes matter enough to report. The aim is a monitor that surfaces signal instead of noise. Other skills in the plugin draw on this work. `/policy-diff` compares a regulatory change with the indexed policy library, and `/reg-feed-watcher` filters its report of new items by the materiality threshold. She runs `/cold-start-interview` in Claude to set these up.